**Q: We keep the Office Store switched off for staff. I figured an admin deployment of Claude for Word would bypass that, but people say they can't see it. Any way around this?**

An admin deployment doesn't always get past that setting. When "Let users access the Office Store" is disabled, admin-deployed add-ins such as Claude for Word may not show up for users.

The workaround is to deploy the add-in with its custom manifest, an XML file that you upload in the Microsoft 365 Admin Center. Download it from:

```
https://pivot.claude.ai/manifest-word.xml
```

Save the file to a secure location. Then upload it under Settings, Integrated apps with "Upload custom apps", assign users, and deploy. Allow up to 72 hours for the add-in to appear.